Out of the box, a Claude Enterprise member's next conversation opens on the model they used last, because the model picker is sticky. An admin may prefer that each new conversation reset to the organization's default model and default effort level, while members remain free to switch either one mid-conversation. To get that behavior, open Organization settings > Models and turn on "Always start with the default model and effort level."